**Practice problem: create, narrow and verify a Claude telemetry destination**

*Task.* You are an admin of a Claude Console organization. Using the Python SDK, add an OpenTelemetry destination, the endpoint to which the Claude API delivers spans. It should send metadata only and cover all workspaces. Then exclude a sandbox workspace in the Console and prove that spans arrive.

*Solution, step 1.* With admin credentials in place, call the Admin API:

```python
import anthropic

client = anthropic.Anthropic()

destination = client.organization.telemetry_destinations.create(
    endpoint_url="https://gateway.example.com/otlp",
    headers={"authorization": "Bearer YOUR_OBSERVABILITY_API_KEY"},
    traces={"content_mode": "metadata_only"},
    workspaces={"type": "all"},
)

print(destination.id)
```

The four arguments give the endpoint, its authentication headers, the trace settings and the workspace coverage. The returned object carries the new `id`. Traces delivered from now on are held outside Anthropic by the service you chose, under its retention and access controls.

*Step 2.* On the OpenTelemetry settings page, make sure the **Workspace** filter shows **All**. Click the destination, switch its **Workspaces** section to **All except**, pick the sandbox, and click **Save**.

*Step 3.* Select a workspace that is still covered and send a Messages API request in playground. In the observability platform, filter on `service.name` = `claude-platform` to find the request's spans.

*Follow-up question.* Could a colleague with the developer role and Workspace Admin in the sandbox have done step 2 through the **More actions** menu?

*Answer.* No. That route, which starts by setting the **Workspace** filter to the colleague's workspace, adds the workspace to a **Selected** destination or removes it from one. This destination did not use **Selected**.